**Why "good at it or bad at it" is the wrong question**

A backend developer sorts his work into two columns: things AI can do and things AI cannot do. The columns keep letting him down, because a task that went smoothly on Monday goes badly on Thursday after a small change in the request.

The working mental model taught in Claude Academy's AI Capabilities and Limitations course replaces his two columns. It describes four properties of AI and treats each one as a continuum, meaning a range along which a task can sit, not a yes-or-no switch. The course then explains characteristic failures as intersections: places where those properties meet. For Thursday's bad result, the developer would consider where the task sat on each of the four ranges and which combination of properties produced the failure.